**Q: Writing the retry policy for Claude batch failures in Python. Which ones go back in the queue untouched, and which need a person to look first?**

The Message Batches API has three cases. An `"expired"` request gets resubmitted. An `"errored"` request with the error type `"invalid_request_error"` failed validation and must be corrected before a retry. Any other `"errored"` request is a server error and is safe to retry.

```python
for result in client.messages.batches.results(message_batch.id):
    if result.result.type == "expired":
        print(result.custom_id, "resubmit")
    elif result.result.type == "errored":
        api_error = result.result.error.error
        if api_error.type == "invalid_request_error":
            print(result.custom_id, "fix first")
        else:
            print(result.custom_id, "retry")
```

In the Anthropic Python SDK the error object is nested two levels deep, at `result.result.error.error`, and the `type` on that inner object is the field to test. `message_batch` is the batch you created.